**Only the last reference survives: a streaming bug**

A streaming client shows one reference for a claim that should have two. The cause can be assignment where accumulation was needed: the handler overwrote the block's citations on each event. The Claude API sends citations singly during streaming, so rebuilding a cited `text` block means keeping a `citations` list for the current block and appending each new arrival. The object to append is found at `delta.citation` in events whose `delta.type` is `citations_delta`, and each such delta holds exactly one.